Customer retention of 100%, with 90% of customers expanding their engagement over time, is what one clinical data company reports. Its clinicians used to search records by hand and now validate findings, a shift that its engineering vice president and CISO, Andrew Crowder, credits to Claude and the Lighthouse platform. Anthropic's case study says making Claude the core large language model fundamentally altered how the business works. The company reporting these figures is Carta Healthcare.